Only an organization admin who holds the HIPAA management permission will find the Claude Console control for making an organization HIPAA-ready, so other members of an eligible organization should ask an admin to do it. The decision can't be reversed: once enabled, the configuration is permanent and an administrator can't disable it. The control is the **HIPAA compliance** card on the Data privacy page (`platform.claude.com/data-controls/privacy`). If the page shows a dropdown menu at the top but no card, choose **Organization** there.